**I installed a Claude plugin that's close to what I need, but it doesn't quite match how my team works. Am I stuck with it as is, or do I have to build a new one?**

Neither. In Claude Cowork, you can tailor an installed plugin to your workflow with Claude's help. While viewing the installed plugin, click "Customize" in the upper right corner. Cowork then opens a new task that already contains a prompt asking Claude to customize the plugin you chose. Click "Let's go" to begin, and work with Claude to adjust the plugin's skills and connectors until they match the way you work.